A university's campus assistant links to servers for the library, housing, dining and course registration, about sixty tools altogether. Its developer wrote keyword rules that guess which tools to attach to each question, and the rules keep missing cases.

The assistant runs `claude-opus-5-6` with the MCP connector, the Messages API beta for remote Model Context Protocol (MCP) servers. For large sets, meaning dozens of tools across several servers, consider enabling `defer_loading` and using it with the Tool search tool, so that only the relevant tools are surfaced for each query. The setting goes in the `default_config` of a server's toolset:

```json
{
  "type": "mcp_toolset",
  "mcp_server_name": "housing",
  "default_config": {
    "defer_loading": true
  }
}
```

Each toolset has its own settings, so some servers can defer while others don't. Claude selects by tool names and descriptions, so those should stay clear and specific.